Sales reps researching a contact need a consistent way to read what that person does, how the relationship is trending, and how the person's career is changing. Those three concerns match the activity, relationship, and job/professional signal types used by the partner-built Common Room plugin, which connects Claude to Common Room's MCP server. The interpretations, along with Spark persona classification and guidance on conversation starters, sit in one reference file of the plugin's contact-research skill in Anthropic's knowledge-work-plugins GitHub repository: the Contact Signals Interpretation Guide.